**What are my options after "cannot be redeemed"?**

Messages API request, sent from a `limited` cloud sandbox in Claude Managed Agents (beta). It tries to redeem a fallback credit and comes back 400. Is the request lost, or can I still get it through?

**Answer:** You have two ways forward. First confirm that the 400 error message includes this text:

```
cannot be redeemed from a sandbox with restricted network access; retry without it
```

That wording marks a Messages API request that redeems a fallback credit from a `limited` sandbox. The fix is to move the call out of the sandbox. Alternatively, send the request again without the credit. Claude Code and the Claude Agent SDK make that retry for you, and in best-effort mode the API does not return this 400 at all.